List calls in the Anthropic Python SDK do not all share one return type, so the type to expect depends on the resource. Listing files, skills or skill versions (`client.files.list`, `client.skills.list`, `client.skills.versions.list`) yields a page of type `SyncPageCursor`. Listing message batches or models (`client.messages.batches.list`, `client.models.list`) yields a page of type `SyncPage`.

```python
file_page = client.files.list(**params)    # SyncPageCursor[FileMetadata]
model_page = client.models.list(**params)  # SyncPage[ModelInfo]
```